An archive-indexing service receives collections far too large for one request, so its developer chops them up by hand and runs the same expensive Claude model on every piece.

The orchestrator strategy fits work larger than one context window. Using multiagent orchestration in Claude Managed Agents, the developer configures an orchestrator agent plus the subagents it can call, each with its own model. With subagents on the next model down, Anthropic measured a cost about a third below the orchestrator's model alone at its default effort, no measurable quality loss, and up to 25 subagents running at a time. On an internal defect-search benchmark, that pairing was Claude Opus 5.5 directing Claude Sonnet 5.5 subagents, one per part.

The service's small routine jobs are a different case. That saving should not be assumed for routine work, which needs measuring first, for accuracy as well as cost.